**Adding Claude API access to a project with npm**

Before a server-side TypeScript or JavaScript project can call the Claude API through Anthropic's library, the library has to be installed as a dependency. It is distributed through the npm registry, so a single `npm install` step is enough:

```sh
npm install @anthropic-ai/sdk
```

What this command downloads is the Anthropic SDK for TypeScript, which npm lists under the scoped name `@anthropic-ai/sdk`.